**Closing a review case in the Claude API**

Once a review case in the Claude API is closed, it can't be reopened, and sending a response closes it. A caller who has reached a conclusion on a case submits that conclusion with `POST /v1/compliance/review/cases/{case_id}/respond`, putting the case's ID in place of `{case_id}`. This beta endpoint is named Respond to Review Case.